"I couldn't find a Claude Code environment for your account. Set one up at claude.ai/code and try again." is a reply that Claude Tag (Claude in Slack) can post in a one-to-one DM. Despite the wording, it usually signals a brief lookup failure and not a missing environment. Mentioning Claude again usually clears it. The message shows up in one-to-one DMs and not in channels because those DMs run on the user's own claude.ai account rather than the organization's setup.